**Q: I built my first MCP App and put my dashboard in an iframe. In Claude the app's panel opens, but the dashboard isn't there. Where do I even look?**

Open your browser's developer console on the Claude page and match the message there to its cause. If you're testing in a Claude app rather than a browser tab, open the console from the app's developer tools.

The panel you see is the view, one rendered instance of your MCP App's UI, and your dashboard is its embedded site. The messages worth finding are a Content Security Policy error that names `frame-src` or `frame-ancestors`, an error that names `X-Frame-Options`, and a line that begins with `[mcp-ext-apps-host]` and names `frameDomains`. Each one points to a different cause.